# Forum answer: "Why does my 40,000-token request in Rust fail before Claude answers?"

**Question.** I generate long product manuals with the Claude API Rust SDK. After I raised `max_tokens` to 40,000, `create()` started returning a failure and nothing seems to go out. I never changed the timeout. I don't want live output, only the finished manual. What now?

**Accepted answer.** Your value crossed the line that matters here, which is 21,333. With the default timeout, `create()` fails before sending any request whose `max_tokens` is above that number, so the API never saw yours. Requests of that size should be streamed.

Streaming doesn't oblige you to show anything live or to look at a single event. Open a stream that accumulates, meaning that it assembles the final message, and then ask it for that message:

```rust
let params = params.max_tokens(40000);
let stream = client.messages().create_stream(params).accumulate().await?;
let message = stream.final_message().await?;
```

Here `client` is your SDK client and `params` is the request you already built. Two details deserve a second look.

First, the limit lives on the params. The opening line rebinds the name `params` to the result of `params.max_tokens(40000)`, and that rebound value is what `client.messages().create_stream(params)` receives. A larger limit such as `params.max_tokens(64000)` is set in the same way.

Second, mind where `accumulate()` sits in the chain. It follows `create_stream(params)` and precedes `.await`. Called in that position, it makes the stream build the final message in addition to delivering events, and `final_message()` hands you that message.

The result suits your case: one complete message, no event loop, and no pre-send failure from `create()`.